"Access blocked" is the page Google shows to someone it has blocked from the Claude Console for Claude Models on Google Cloud (Anthropic managed). It carries an error code such as `access_not_configured` or `admin_policy_enforced`, and it can include a message from the administrator or a way to request access. The block is removed when the administrator allows the Claude Console app in the Google Admin console. Changes can take up to 24 hours to take effect.